# Questions from administrators who serve Claude Desktop from the Claude apps gateway

**Can I take the 1M context choice out of Claude Desktop's model picker?**

Yes. In `gateway.yaml`, give the policy this variable in the `env` block under its `cli` key:

```yaml
managed:
  policies:
    - match: {}
      cli:
        env:
          CLAUDE_CODE_DISABLE_1M_CONTEXT: "1"
```

Then look through `models` and remove any entry with an `id` ending in `[1m]`, since the gateway goes on serving it otherwise. Developers matched by the policy get the variable in their terminal sessions as well.

**Can Claude Desktop itself pass policy to Claude Code?**

It can. Claude Desktop is an embedding host, and such hosts can supply policy through the SDK's `managedSettings` option. The `allowManaged*Only` locks let an administrator restrict it.

**What must Desktop users do before I enable `require_loaded_settings`?**

That setting makes the gateway reject most programs other than Claude Code, and the Desktop update is the second of four ordered steps that precede it. First, developers update Claude Code to v2.1.340 or later. Second, they update Claude Desktop to v18.57950.0 or later, and you serve its configuration from the gateway. Third, you add `CLAUDE_CODE_GATEWAY_HINT_HEADERS: "1"` to `env` in every policy with Claude Code settings and allow an hour for open sessions to pick it up. Fourth, you warn developers that `claude plugin eval` stops working. Only after all four do you set `require_loaded_settings: true` beside `policies`.